**Q: I'm writing a parser for review cases from the Claude platform's beta Compliance API. What kinds of actions by Anthropic can appear on a case?**

They are described by `BetaComplianceReviewCaseAction`, which represents an action that Anthropic took on the flagged traffic or because of the case. It is a union of three types:

- `BetaComplianceReviewRefusalAction`
- `BetaComplianceReviewWarningLetterAction`
- `BetaComplianceReviewOrganizationBannedAction`

These three are not a fixed set. New types can appear, so your parser should accept a type that it doesn't know. In practice, give your handling of case actions a fallback branch for unrecognized types instead of raising an error on them.